**Conquest Planning and Envestnet connectors**

Conquest Planning's connector in Claude for Financial Advisors brings its Strategic Advice Manager planning engine into Claude. Advisors can use it to create new client plans, review and apply strategies, update existing plans and prepare for client meetings. Envestnet's connector in the same Anthropic suite lets advisors summarize Tamarac accounts and households in natural language, with a financial plan snapshot from MoneyGuide.